**Local redirect URIs on a Linked billing app**

Local redirect URIs are those on `localhost`, `127.0.0.1`, or `[::1]`. A Linked billing app (Claude Platform OAuth, beta) can use them even though they aren't on its homepage's domain, and the Claude Console leaves them out of its check for proven domains. They aren't exempt from review, though: changing one on a live app still sends the app to Anthropic's review. Organizations with invoiced billing are the exception, since none of their changes are reviewed.